**We group IAM roles by vendor and feature, using names and paths. Any naming restrictions for roles that use the EFS bucket?**

Keep `anthropic-efs-` out of both the name and the path of any role of yours that needs the bucket, including the role that deploys the CloudFormation template. The bucket policy of an Enterprise Frontier Safeguards (EFS) stack refuses every IAM role whose name starts with `anthropic-efs-`. The only exception is for roles that meet three conditions together: they are in the same AWS account, they have no path, and their names start with `anthropic-efs-<RoleDigest value>-`, where `RoleDigest` is the 20-character value that makes the stack's role names its own. Change your role's naming rather than the policy, which must not be edited after deploying.